**Troubleshooting: an organization resource in the Anthropic Rust SDK lacks `create` or `delete`**

*Symptom:* you look for `create` or `delete` on a resource under `client.organization()` and the method is not there. On some resources the method has a different name, and on others it does not exist.

**Workspaces of a telemetry destination: different names.** `client.organization().telemetry_destinations().workspaces()` uses `add` and `remove`. `add(WorkspaceAddParams)` sends `POST /v1/organizations/telemetry_destinations/{destination_id}/workspaces/{workspace_id}` and returns `TelemetryDestinationWorkspace`. `remove(WorkspaceRemoveParams)` sends `DELETE` to the same path and returns `DeletedTelemetryDestinationWorkspace`. To see the current workspaces, `list(WorkspaceListParams)` gets `/v1/organizations/telemetry_destinations/{destination_id}/workspaces` and returns `Page<TelemetryDestinationWorkspace>`.

**Plugin installation settings: `remove` deletes, and there is no `create`.** On `client.organization().plugins().installation_settings()`, `remove(InstallationSettingRemoveParams)` sends `DELETE /v1/organizations/plugins/{plugin_id}/installation_settings/{target}` and returns `DeletedPluginInstallationSetting`. The `POST` method for that path is `update(InstallationSettingUpdateParams)`, returning `PluginInstallationSetting`. `list(InstallationSettingListParams)` gets `/v1/organizations/plugins/{plugin_id}/installation_settings` and returns `Page<PluginInstallationSetting>`.

**RBAC (role-based access control) roles: reads only.** `client.organization().rbac_roles()` has no create, update or delete method. `retrieve(RbacRoleRetrieveParams)` gets `/v1/organizations/rbac_roles/{rbac_role_id}` and returns `RbacRole`. `list(RbacRoleListParams)` gets `/v1/organizations/rbac_roles` and returns `Page<RbacRole>`.

**Plugin marketplaces: `update` exists, while `create` and `delete` do not.** On `client.organization().plugin_marketplaces()`, `retrieve(PluginMarketplaceRetrieveParams)` sends `GET` and `update(PluginMarketplaceUpdateParams)` sends `POST` to `/v1/organizations/plugin_marketplaces/{marketplace_id}`, and both return `PluginMarketplace`. `list(PluginMarketplaceListParams)` sends `GET /v1/organizations/plugin_marketplaces` and returns `Page<PluginMarketplace>`.